**Q: Finance wants a ceiling on what we spend with Claude Team. Possible? Per person too?**

The Claude Team plan includes spend controls for this. An organization can set a spending cap that covers the organization as a whole. Caps for individual users are also supported, but with a qualifier: per-user caps are offered where available, so confirm that the option appears for your organization before promising finance a person-by-person limit. Spend controls come with Standard seats, and because Premium seats include all Standard features, they apply to a team that uses either seat type or a mix of both.